A film-production coordinator named Mateo holds daily planning calls on Zoom. He asks the studio's developer two things about the note-taking software being built for those calls: will an extra name show up among the attendees, and can the software speak up during the call?

Both answers are no if the developer builds an RTMS (Real-Time Media Streams) bot. The RTMS bot guide in the partner-built Zoom plugin, in Anthropic's anthropics/knowledge-work-plugins repository on GitHub, describes these bots as "invisible read-only services that subscribe to meeting media streams via WebSockets." It adds that they do not appear in the participant list.

The bot does not join as a visible participant. It opens WebSocket connections and subscribes to the meeting's streams instead. Read-only means that it receives media and does not interact. A bot that attendees can see, with full meeting control, is a different approach: a Meeting SDK Bot (Linux).